Site foremen join Ingrid's construction progress calls from places with weak signal, and she wants the web app to flag whose connection is struggling and in which direction. The Zoom Video SDK for Web provides `network-quality-change` for this. Its payload carries `userId`, `type` ('uplink' or 'downlink') and `level`, a score from 0 to 5 on which 0 is unknown, 1 is bad and 5 is excellent. The example in the event-handling guide of the Zoom plugin for Claude shows a warning when `level <= 2`:

```javascript
client.on('network-quality-change', (payload) => {
  const { userId, type, level } = payload;
  
  if (level <= 2) {
    showNetworkWarning(userId, type);
  }
});
```

The warning function receives both the user and the direction. Because 0 also satisfies `level <= 2`, this test warns on unknown quality too.